**I saw Claude in Excel used on an ASC 606 model. Isn't it only for revenue accounting? I work on budgets.**

Validating an ASC 606 revenue recognition model is just one use case. The same approach in Claude in Excel works for any multi-sheet model where you need to do one of three things: understand the structure, catch problems, or extend what is already built. Budgets, forecasts and audit workpapers all fit.

For a budget workbook, you could open the Claude sidebar in Excel and start with "Walk me through this model." Claude reads every sheet, explains how they connect and surfaces problems such as duplicate entries or missing data. From there you can describe new columns, calculations or charts for it to add.